Auditing a valuation workbook depends on telling typed-in inputs apart from calculated cells. That becomes impossible if every cell has black text, if fills are the only color used, or if blue and black are applied to the wrong cells, and each of those also breaks the requirements of the xlsx skill that handles spreadsheet operations. Font color carries the distinction: hardcoded inputs are blue, formulas are black and links between sheets are green. This convention is what Anthropic's dcf-model skill, the discounted cash flow skill in anthropics/financial-services, tells Claude to follow.